A product designer is tired of slide decks that describe AI features in the abstract. Before she sketches an assistant for her company's app, she wants to watch a model doing actual work inside shipping software.

The on-demand Anthropic webinar "Production-Grade Agents on Claude Sonnet 5: Live with Zed and ClickHouse" includes two live product demos. Zed and ClickHouse each show Claude Sonnet 5 running inside their own product, on real workflows, and present the results they are getting.

This suits her because the demos take place in the companies' own products, and there are two to compare. Zed is represented by backend engineer Neel Chotai, and ClickHouse by Ryadh Dahimene from AI/ML Product. Musa Mohannad, from Applied AI at Anthropic, appears alongside them.